A bookkeeper at a gym chain has been asked whether an AI assistant could help with the month-end routine. Before saying yes, Devon needs to know which kinds of records it could reach. His work touches member accounts, their recurring memberships, the bills sent out, the money received, and the pricing tiers the gyms offer.

The Zoho Billing MCP connector, listed in the Claude marketplace, names its scope directly. Its listing says it can manage customers, subscriptions, invoices, payments, plans, and related billing records. Devon can match his tasks against those types: member accounts are customers, memberships are subscriptions, bills are invoices, money received is payments, and pricing tiers are plans. The connector enables AI assistants to interact with this billing and subscription data using natural language, so he would describe what he needs in plain words.